**Apart from the quickstart, does the Zoom plugin for Claude point to any real-world Team Chat examples? I'd especially like one that uses an AI model.**

It does. Alongside the Chatbot Quickstart, the build-zoom-team-chat-app skill in the Zoom plugin (part of Anthropic's knowledge-work-plugins repository) lists four Zoom sample apps on GitHub:

- **Claude Chatbot** (zoom/zoom-chatbot-claude-sample): an AI chatbot with Anthropic Claude, which is the one you're after.
- **Unsplash Chatbot** (zoom/unsplash-chatbot): image search with a database.
- **ERP Chatbot** (zoom/zoom-erp-chatbot-sample): Oracle ERP with scheduled alerts.
- **Task Manager** (zoom/task-manager-sample): a full CRUD (create, read, update, delete) app.

For a wider view, the skill's Sample Applications Guide, `references/samples.md`, analyzes 10 official samples.